A property-management startup wants its agent to handle routine maintenance tickets unattended, but never to cancel a contractor booking just because a tenant's message says so.

Claude Managed Agents (beta) handles this with a `permission_policy` on each tool. The policy determines what the server does with a tool call: `always_allow` allows it, `always_ask` holds it for approval, and `auto` has the server evaluate it.

The recommendation is `auto` on most tools. Switch a tool to `always_ask` in either of two cases: its changes outside the sandbox cannot be undone, or end-user text that the application relays, or text in a tool result, should not be enough to make it run. The cancellation tool falls under the second case, since tenants' words are relayed to the agent. Its policy value is:

```json
{"type": "always_ask"}
```

The routine ticket tools can use `{"type": "auto"}`.